The design review template at a shipyard's software team ends with a box titled "Risks." A developer automating Claude's setup for each vessel's Slack channel has left it blank and asks what belongs there.

His project relies on the Claude Tag API, in beta for Claude Enterprise organizations, which configures Claude Tag: Claude answering mentions in Slack. Three entries fit the box.

1. **The key outlives its creator.** An Enterprise Admin API key belongs to the organization and keeps working after that person leaves, so it stays unshared and out of source control.
2. **People edit the same settings.** Between the API, claude.ai and Slack, the later change wins. Claude Tag read-only mode stops most manual changes.
3. **Removal is final.** Removing a channel from Claude Tag deletes its sessions and memory, with no undo.